**My architecture has plugins that get activated and a lot of plain imports. How should those two relationships look in a code map from the Playground plugin?**

The code map template of the playground skill, in Anthropic's claude-plugins-official repository, has a connection type for each. Plugin or skill activation uses the `skill-invoke` type, drawn as an orange (#f97316) line with a long dash pattern of 8,4. Import and require relationships use the `dependency` type, drawn as a gray (#6b7280) dotted line. You choose the style by setting the `type` field on a connection object, so an import between two modules would be recorded with `type: 'dependency'` and a skill activation with `type: 'skill-invoke'`.